Cleanup day for a trivia-night question writer has two tickets: trim the list of testers, and remove an older version of the app that three pubs still pay for. Both look like housekeeping, and both cut billing connections.

The app uses Linked billing, part of Claude Platform OAuth (beta), where a customer approves an app and their Claude organization pays for its usage. Removing a test user from the app's **Test users** list ends the connection that this user approved. Deleting the app goes further and ends every customer connection at once.

Anthropic emails the customer about neither action. Before trimming the list, the developer should check which testers approved a connection that's still needed. Before deleting the older app, the developer should tell the three pubs directly, because no message from Anthropic will explain the disconnection.